**If a teammate shares a project with a new hire who hasn't joined our org yet, does anything get recorded before they join?**

Yes, the Compliance API logs it as `pending_share_created`, available from `GET /v1/compliance/activities`. A pending share is a share of a project or skill made for an email address that isn't yet an organization member. The activity gives you four specific fields:

- `invitee_email`: the address the share was created for
- `resource_id`: the tagged ID of the resource being shared
- `resource_type`: what kind of resource it is
- `role`: the role the invitee will be granted on joining the organization

That `role` is a future grant, taking effect once the person joins. The `actor` field shows who created the share.